**If we follow Anthropic's AI-native SDLC playbook, does Claude take over code review completely? My engineers think humans stop reviewing pull requests.**

Your engineers have half of it. In "The AI-native SDLC playbook", a Claude Academy course, Claude does review every pull request. Human review does not disappear, though: people still review some code by hand, and the course explains which code that is. The playbook, whose SDLC abbreviation means software development lifecycle, is written for large enterprises where the review queue cannot be allowed to build and code cannot ship under-reviewed. It treats Claude's review of all pull requests and the remaining manual review together.